Publication and authorship decisions, protocol design and amendments, and study oversight belong to a group made up of the Principal Investigator, sponsor, key opinion leaders (KOLs) and biostatistician: the steering committee, included where applicable. Its statistical member has separate duties too, namely validating the sample size, producing the randomization schedule, authoring the statistical analysis plan (SAP), running the analyses and any planned interim analyses, drafting statistical sections, and supporting regulatory submissions. Both descriptions come from Section 10.5, Key Roles and Study Governance, in Anthropic's clinical-trial-protocol skill.